# Troubleshooting: a Claude Code artifact didn't publish or didn't open

An artifact is a live web page that Claude Code publishes from a session to a private URL on claude.ai. In the normal case, the first publish ends with Claude printing the URL and your browser opening the page. The entries below cover departures from that.

**Claude says it can't publish, or writes a local HTML file with no link.**
Either symptom means artifacts aren't enabled for this session. Check the availability requirements. The supported plans are Pro, Max, Ultra, Team, and Enterprise, and being on one of them is not the whole list, since other requirements apply too.

**The terminal shows `Artifacts need a claude.ai login`.**
You need to sign in before artifacts can be published.

**The artifact was published, but no browser tab appeared.**
Two causes are worth checking:

1. *The environment suppresses the tab.* Look for the following setting, whose purpose is to keep the browser from opening:

   ```text
   CLAUDE_CODE_ARTIFACT_AUTO_OPEN=0
   ```

2. *The prompt arrived remotely.* If you sent it through Remote Control from claude.ai, Claude Desktop, or the Claude mobile app, no tab opens on the machine that is running the session. This is expected behavior. The browser opens on that machine the next time Claude publishes the artifact in response to a prompt you type at the terminal.

**The browser opens and you don't want it to.**
Set `CLAUDE_CODE_ARTIFACT_AUTO_OPEN=0` in your environment.